**I'm writing a sliding window over `messages` for a long-running agent. What happens at the window's edge when a tool call was answered with `status: "running"`?**

The window can't cut freely through such a call. Async tools on the Messages API set two retention rules, depending on whether the call has ended:

- **Still running:** the call and every one of its results must stay in `messages`, however old they are.
- **Ended:** the call and its first result must stay for as long as `messages` contain any later result of that call.

Suppose a render job's final result sits inside your window while its `tool_use` block and first running result fall outside. You have to keep those two as well. The API reads a call's state only from the conversation.